# Kubernetes or Docker Compose: where the 0.20.0 upgrade of self-hosted Claude Managed Agents differs

Self-hosted Claude Managed Agents has two deployment targets, and access to the product is requested from the Anthropic account team. The preparation for an upgrade to 0.20.0 diverges in several places.

| Topic | Kubernetes | Docker Compose |
| --- | --- | --- |
| Home of server settings | Under `server.config` in the server values file | `compose.config.yaml` |
| Setups with extra steps | Egress gateway, your own sandbox image, the Files API, a separate database role for migrations | Agent identity, a separate database role for migrations |

## Specific to Kubernetes

Copy `cma-server-values.yaml` and every sandbox values file, for example `cma-values.yaml`, to the new archive's top directory. Each copy needs this top-level line, or `helm upgrade` fails:

```yaml
release: 0.20.0
```

Chart values are distinct from server settings and are placed outside `server.config`.

The upgrade machine also needs `pg_dump`. Match its major version to the database server's, which is 16 or later, because a restore can fail otherwise. Verify the connection in advance, using the password that a default install stores in the `cma-server-db` Secret.

## Specific to Docker Compose

Two environment variables describe the stack to Compose. A stack with extra Compose files needs the complete list in `COMPOSE_FILE`, counting `docker-compose.yml` and any `docker-compose.override.yml`:

```bash
export COMPOSE_FILE=docker-compose.yml:docker-compose.egress.yml
```

A stack with a custom project name needs that name exported as `COMPOSE_PROJECT_NAME`.